**Q: After Anthropic's clinical-trial-protocol skill finishes the intervention details, how does it record that progress?**

Once Claude has written `waypoints/03_protocol_intervention.md`, Step 3 of the clinical-trial-protocol skill in Anthropic's anthropics/healthcare repository has it update the tracking file `waypoints/02_protocol_metadata.json`. There are four changes: set `step_3_status` to "completed", set `protocol_status` to "intervention_complete", add to the `sections_completed` array, and update the notes. The status fields in the skill's example metadata look like this after the update:

```json
"protocol_status": "intervention_complete",
"step_2_status": "completed",
"step_3_status": "completed",
"step_4_status": "pending",
```

In that example, `step_4_status` remains "pending", and a note says "Continue to Step 4 for assessments, statistics, and operations".